To learn how much more traffic a Claude model will accept next minute, read the text of the 429 error returned after a sharp usage increase. That message usually gives three figures: the current cap on growth, the step allowed above the recent peak, and the organization's rate limit. Hardcoded figures can go stale, because the step and the starting amount (the lowest the cap can go) differ between models and can change. These values define the Claude API's ramp limit.